**Beta features and auto mode's review on self-hosted runners**

A proxy or gateway should accept beta features before you delete `CLAUDE_CODE_DISABLE_EXPERIMENTAL_BETAS` from a Claude Code self-hosted setup, which is a public beta for Team and Enterprise plans. Deleting the variable at that point is the remedy for one way of missing auto mode's server-side review, and finding that it was never set means the next step is reporting an issue. The runner's log names this case with `off reason=betas_off` on its `auto mode server check` line. That line needs v2.1.341 or later on runner and session, and any release may change its text.